**My understanding is that the MyCase plugin for Claude is strictly read-only. Is that right?**

Not on every plan. For firms on the Advanced MyCase plan, the 8am MyCase plugin lets Claude add and update records in MyCase, 8am's legal practice management software, as well as read them. Examples include creating tasks, events, notes, time entries and expenses, and sending a message to a client through the MyCase client portal. These write abilities are tied to the Advanced plan. Some actions stay off limits through Claude: records can't be deleted, and payments can't be recorded or moved. Any change Claude makes runs under the MyCase permissions of the user who signed in.